**How do I get a CI failure or a Telegram message to show up inside my Claude Code session?**

Use Channels. In Claude Code, channels push events from chat apps or from your own servers into a session, so Claude can react to things that happen outside it. Telegram and Discord are examples of chat apps that can send events, and your own server can be the sender too. Claude runs on your machine in the command-line interface (CLI) for this. To set it up, either install a channel plugin or build your own channel. Reacting to external events such as CI failures or chat messages is the use it suits best.